Matching Anthropic's default ES256 signature in the Sign in with Claude beta looks different depending on what verifies the ID token. On a WorkOS OIDC connection, it is done under **Advanced settings** by choosing ES256 for the WorkOS **ID token signing algorithm**, which is separate from the Claude Console setting with the same name. In a Spring Security app using OAuth 2.0 login, the piece to configure is a resolver whose expected algorithm is ES256, as its Advanced Configuration docs explain.